Marisol runs a small bakery's marketing by herself and does all her design work in Canva. In one week she needs social posts, a slide deck for a wholesale buyer, and files exported for print. She wants to know whether one Claude add-on covers that range of jobs.

Canva Design Skills - Automations.app is a plugin in the Claude marketplace, made by Automations.app. Its listing describes it as "Twelve independent Canva design workflows for briefs, brand kits, social assets, ads, presentations, templates, accessibility and export." Marisol's three jobs match three of those areas: social assets, presentations and export. The listing calls the twelve workflows independent. To get the plugin, she uses the Add to Claude link on its marketplace page, which opens in a new tab.